**Our ops staff want to type "which servers were restarted last night?" and get real answers from our internal API. What Claude Platform feature does that?**

Tool use on the Claude API. It acts as the bridge between a natural-language request and the existing system that fulfills it, whether that system is an internal API, a database or a filesystem.

You describe the available operation as a tool with a schema. Claude reads the staff member's question, decides to call that tool, and returns a `tool_use` block with JSON arguments. Your application makes the HTTP call to the internal API and passes the output back in a `tool_result` block, and Claude turns it into an answer. Integration resembles any typed interface: define the schema, handle the callback, return a result.